`count_tokens` and Batches apply the same forced-tool-use restriction as regular Claude API requests. Forced tool use means `tool_choice` set to `{"type": "any"}` or `{"type": "tool", "name": ...}`. On models that reject it, such as Claude Opus 5.6 and Claude Fable 5.1, those values produce a 400 error on `count_tokens` and in Batches too, with the message `tool_choice: type "tool" and "any" are not supported for this model.`